To see what happens when a request is shaped unusually, the builder of a board-game rules bot wants a bare number to take the place of a whole object in a Claude API call. Go's type system insists on the struct.

The Anthropic Go SDK provides the generic function `param.Override[T](any)` for this. The type parameter `T` names the struct that is expected, and the argument is the custom value that gets sent instead of it. With the placeholder type `FooParams`:

```go
custom := param.Override[anthropic.FooParams](12) // the number 12, not an object
```

The entire struct is replaced. If the developer only needed to add a key to the body or change one, the better choice would be the request struct's `.SetExtraFields(map[string]any)` method, which for security reasons should be used only with trusted data.